**My agent's MCP tools vanished, but the session keeps running. How do I get them back?**

*This is on self-hosted Claude Managed Agents. The MCP server lives on our internal network. Do I need to throw the session away?*

Try reconnecting first. When a session can't reach an MCP server, it carries on without that server's tools.

Start by correcting the connection or authentication failure. Because your MCP server is inside your network, verify that your Managed Agents server is allowed to reach a private address. Next, send the session a message: the server retries most failed connections on every turn.

A new session is needed if the tools remain absent after that, since certain failures are never retried.